The SDK tiering system in SEP-1730, a Model Context Protocol (MCP) proposal created on 2025-10-29, was designed to help users make informed decisions when choosing an SDK. It answered three problems of that time. No standardized way existed to tell which SDKs supported specific MCP features, such as OAuth, sampling or transports. Commitment levels for bug fixes, security patches and feature updates were unclear. Users also had no visibility into when an SDK would support new protocol versions. SEP-1730 is now a Final, historical record.